**Remove Slack Channel (Claude Tag API, beta)**

```
DELETE /v1/organizations/claude_tag/slack_channels/{id}
```

Remove Slack Channel takes a Slack channel out of Claude Tag in two stages. The channel's stored settings and its Bundle Targets are deleted at once. Afterwards, in the background, the channel's sessions and their transcripts, its memory, its routines and the artifacts published from it are deleted. Nothing removed this way can be restored. The Slack channel itself and its messages stay as they were.